**Decision guide: does Amazon Bedrock fit a PHP project's Claude model and features?**

`MantleClient` is the Anthropic PHP SDK's client for the Messages-API Bedrock endpoint. Three questions settle whether it suits a project and which SDK version to install.

**Which model is needed?**

- Claude Opus 5.6, Claude Sonnet 5.6, Claude Fable 5.2 and Claude Mythos 5.2 are not on this client. A project that depends on one of them cannot use `MantleClient` for it.
- For a model older than Claude 4.7, hold the SDK at 0.x with `composer require "anthropic-ai/sdk:^0.61"`. The reason is the API version: SDK 1.0.0 and later send `2026-10-21`, and Bedrock takes that value only for Claude 4.7 and later.
- Whichever model is chosen, its Bedrock ID begins with `anthropic.`. Claude Opus 5.5 is `anthropic.claude-opus-5-5`.

**Will Claude call tools?** The SDK's tool runner is a beta helper reached through `$client->beta->messages->toolRunner()`. `MantleClient` has no `->beta` through at least version 1.22.0, so budget time for a manual tool loop that your code runs itself. `Foundry\Client`, the Microsoft Foundry client, shares this gap.

**How will the application authenticate?** AWS credentials come from the environment, and reading them requires `composer require aws/aws-sdk-php`.

When the answers line up, the setup is short:

```php
use Anthropic\Bedrock\MantleClient;

$client = new MantleClient(awsRegion: 'us-east-1');

$message = $client->messages->create(
    model: 'anthropic.claude-opus-5-5',
    maxTokens: 16000,
    messages: [
        ['role' => 'user', 'content' => 'Explain idempotency in one paragraph.'],
    ],
);
```